The job-post-builder skill in Anthropic's Small Business plugin gives Claude a firm rule for role intake, the first phase in which details about a position are collected: "Never guess at a field to avoid asking." The skill's stated reason is that a wrong assumption about compensation or credentials costs more than a question does, so a missing field is something Claude asks the user about.